A research coordinator at a community hospital learns that her clinic will join a multi-site drug trial. She wants to know what the protocol will expect her site to keep on file. The trial's protocol follows the NIH/FDA template for Phase 2 and 3 IND/IDE clinical trials, which the clinical-trial-protocol skill in Anthropic's anthropics/healthcare repository includes as an asset. Section 10.1.9 of that template, "Data Handling and Record Keeping", answers her. Each participating site will maintain appropriate medical and research records for the trial. Those records must comply with International Conference on Harmonisation Good Clinical Practice (ICH GCP) and with regulatory and institutional requirements for protecting the confidentiality of participants. The heading itself takes no text; the details of data handling and record keeping go in the subsections beneath it.